How many pieces have to be filled in before a bookshop's own system can stand behind a chat assistant for shoppers? A freelance developer asks this while quoting a job built on the shopping agent in Anthropic's repository anthropics/commerce-agents.

The count comes from `backend.py` in the `shopping_agent` package, found under `shopping-agent/core`. That module defines `StorefrontBackend`, which a deployment implements. `StorefrontBackend` has 11 required methods. Beyond those 11, it has three more: `get_account_context`, `get_disclosure` and `checkout_handoff`.

The developer should note how checkout works in this repository when scoping the job. Nothing in it places an order or charges a card: `checkout` renders the cart for the host to complete.